Marisol runs operations for a small design studio and already does much of her planning in Claude. Whenever she wants the team's opinion on something, she stops, opens another application, and builds the question there. She wonders whether she could gather that input from the place where she is already working.

Polly is built for this. It is a plugin listed in the Claude marketplace at claude.com/marketplace/plugins/polly, and its listing says that it brings team engagement and participation workflows directly into Claude. The tagline reads: "Create polls, surveys, standups, Q&A, and more without leaving Claude". Marisol can open that marketplace page and use its "Add to Claude" link, which opens in a new tab.